# Decision guide: which Claude Code variable shortens the wait on a silent connection?

Claude Code has several timeout variables, all set in the environment before launch. The right one depends on when the silence happens.

**Bytes stop arriving mid-stream.** Choose `CLAUDE_BYTE_STREAM_IDLE_TIMEOUT_MS`. It sets the byte-level watchdog, the timer that aborts when no bytes arrive on the wire, and leaves the event-level watchdog (no parsed response events) alone. Claude Code clamps the value to between 10 seconds and 30 minutes. For the byte-level watchdog it wins over `CLAUDE_STREAM_IDLE_TIMEOUT_MS`, the variable both watchdogs share.

**Response headers never arrive, and the first-byte deadline runs on your connection.** That deadline covers the direct Anthropic API and Claude Platform on AWS when no gateway routes them, plus Amazon Bedrock with `CLAUDE_ENABLE_BYTE_WATCHDOG_BEDROCK=1`. Choose `CLAUDE_STREAM_FIRST_BYTE_TIMEOUT_MS`. While it is unset on these connections, `CLAUDE_STREAM_IDLE_TIMEOUT_MS` and `CLAUDE_BYTE_STREAM_IDLE_TIMEOUT_MS` move the deadline as well.

**Response headers never arrive in a Claude apps gateway session.** The deadline is opt-in there, and setting `CLAUDE_STREAM_FIRST_BYTE_TIMEOUT_MS` is what turns it on.

**Response headers never arrive, and no first-byte deadline runs.** This is the case on Google Cloud's Agent Platform and Microsoft Foundry, for example. Give `API_TIMEOUT_MS` a positive value under `300000`, and an unanswered request is retried in less than 5 minutes. The variable bounds the wait for headers only; it does not limit how long a response streams afterward. Keep it higher than both the longest header wait and the longest non-streaming request you expect, since a request that needs more time times out again on each retry.